**Annotated request bodies for Update Bundle Repositories**

The JSON bodies below go to Update Bundle Repositories in the Claude Tag API, a beta for Claude Enterprise organizations. Each starts from a Bundle whose current read shows `acme/*` under write access and `tools/lint` as read-only.

```json
{"repositories": ["acme/api"]}
```

This replaces the write access list and leaves the omitted read-only list unchanged. Although it narrows access, `acme/api` is an *added entry*, meaning one that a current read doesn't return in the same list. It must be in a connected GitHub organization, and the GitHub App must reach it because it names one repository. A name that only an earlier read returned counts as added too.

```json
{"repositories": ["acme/*", "acme/api"]}
```

Refused: the write access list can't combine `owner/*` with a repository of that owner.

```json
{"repositories": ["acme/*", "tools/lint"]}
```

Refused: only one list was sent, and the added entry covers a repository held in the other.

```json
{"repositories": ["acme/*", "tools/lint"], "read_only_repositories": []}
```

This is the correct move, with both lists sent. Keeping `tools/lint` in the read-only list here would be refused, because the same request's write access list covers it.

The empty list clears, and so does `null`. Use the client's empty list: `[]`, `[]string{}` in Go, `List.of()` in Java, or `--repository '[]'` (write access) and `--read-only-repository '[]'` in the CLI. Clearing doesn't end access that a removal leaves, such as another Bundle's write grant.

Whenever one entry is refused, nothing is stored. Order, letter case, and repeats within a list are ignored. Entries missing from a sent list are removed even if someone added them in claude.ai, so merge a saved copy with a fresh read first.